"Something went wrong" is all a community forum's moderation tool logs when Claude declines to process a post. The moderators want to know why, and the Java developer wants more to record than a generic line.

The Claude API signals a declined request through its stop reason and attaches structured stop details. In the Claude Java SDK, when `stopReason()` equals `Optional.of(StopReason.REFUSAL)`, the response includes `stopDetails()`. That call returns an Optional, and the `category()` and `explanation()` inside it are Optionals as well, so each level is read with `.ifPresent(...)`.

```java
if (response.stopReason().equals(Optional.of(StopReason.REFUSAL))) {
    response.stopDetails().ifPresent(details -> {
        details.category().ifPresent(c -> System.out.println("Category: " + c));
        details.explanation().ifPresent(x -> System.out.println("Explanation: " + x));
    });
}
```

Since `stopReason()` is itself an Optional, the comparison is against `Optional.of(StopReason.REFUSAL)` and not the bare constant.